**Q: I'm watching `claude_ai_project_sharing_enabled` in the Compliance API. That covers sharing chats org-wide too, right?**

No, sharing a chat across the organization has its own entry type. The Claude.ai setting that lets members share a chat with everyone in the organization is recorded as `claude_ai_chat_org_sharing_enabled` (the `ClaudeAIChatOrgSharingEnabled` object). The type you're watching concerns projects: whether members can share them with new people, groups, or the whole organization.

Both types turn up in the same place, the `updates` array of a `ClaudeOrganizationSettingsUpdated` activity in the Claude Compliance API's `GET /v1/compliance/activities` response. To follow organization-wide chat sharing, add a match on `claude_ai_chat_org_sharing_enabled` and read its `previous_value` and `current_value`, each an optional boolean or null.